**Interview questions on message thread failures, with model answers**

These questions cover message threads on the Messages API, a beta enabled by the `message-threads-2026-08-12` header. A create request stores the conversation, and a continue request adds new messages after a given response `id`. "Replay" means sending the whole conversation in a new create request.

*Which thread error codes exist, and how do their types differ?* There are five. `thread_not_found` has status 404 and `error.type` `not_found_error`. The other four are `thread_fingerprint_mismatch`, `thread_already_continued`, `thread_continue_in_flight`, and `thread_unsupported_request`, each with status 400 and `invalid_request_error`.

*Does one of these errors consume tokens or extend the thread's life?* It does neither. The API returns it before the model runs, so no tokens are used, and the thread and its expiry time are untouched.

*Your HTTP client timed out, retried at once, and got `thread_continue_in_flight`. What happened?* A continue request from that same response `id` is still running, most likely the attempt that timed out. Let it finish and continue from its response `id`, or replay.

*The client retries later and now sees `thread_already_continued`. What next?* That `id` has had its one continuation. If the client has the thread's latest response `id`, it continues from there. If the response never reached it, it replays.

*An agent combines async tools with a thread. Which error should you expect?* In some cases, a 404. It can occur on a continue request that sends a `tool_result` block with `status: "running"`, or a later block for such a call. It is possible, not guaranteed.